**What browser use keeps local and what it sends**

The browser use tool for Claude (`browser_toolset_20260801`) drives a browser that your application runs, and nothing executes on Anthropic's side. Three things therefore remain in your environment: the browser session, downloads and uploaded files. Three other things leave it once you return them in tool results: screenshots, page text and tab state. These become part of the API request and follow its retention terms, either the standard policy or your zero data retention arrangement.